Customers of an esports match-recap service connect without trouble, yet about an hour later renewing their access fails. Dario had copied the permission list from the first request into the renewal.

Claude Platform OAuth, in beta, returns `invalid_scope` when a refresh of a billing connection (one approved with `billing:attribution`) includes a `scope` parameter. The refresh should carry only these parameters:

```text
grant_type=refresh_token
refresh_token=<the current refresh token>
client_id=<the app's client ID>
client_assertion_type=urn:ietf:params:oauth:client-assertion-type:jwt-bearer
client_assertion=<JWT from the identity provider>
```

Had the refresh been clean, Dario would have two more causes to consider. `invalid_scope` also appears when the requested scope isn't allowed for the app, and when `billing:attribution` was removed from the app. In that last case, a code exchange also uses up the authorization code.